**Sandbox worker exits without running any tool calls**

If the worker in a self-hosted Claude Managed Agents (beta) sandbox exits with a credential error before running any tool call, look at two causes. The work item's secret, the credential issued for the session, may not be reaching the sandbox. Or the worker may be older than the versions that run on the secret alone: `ant` CLI 1.32.0, Python SDK 1.5.0, TypeScript SDK 0.125.0, Go SDK 1.72.0. Verify the version and the forwarding. Adding the credential that the message names is the wrong fix, because that credential is the environment key.